The founder of a two-person legal-research startup wants to know what each agent run costs so she can price her service. She would like a running tally without adding up tokens herself.

Each Claude Managed Agents session has a `usage` field with cumulative figures: `input_tokens`, `output_tokens`, `cache_read_input_tokens`, a `cache_creation` breakdown with 5-minute and 1-hour entries, `list_cost`, `active_seconds` and `server_tool_use` counts. The cache TTL is 5 minutes by default. `list_cost` is expressed in whole US cents and priced at public list rates.

The same snapshot is emitted as a `session.usage` event right before every idle, so she can record a figure each time the agent pauses. These numbers are for cost tracking only and stop nothing. If she wants spending to halt at a limit, she needs a session budget.